# Worked example: 400 support tickets through a Message Batch

An app needs one-sentence summaries of 400 tickets from Claude Opus 5.5 and can wait for them, so it sends a Message Batch, many requests in one API call. With the Python SDK, where `tickets` maps ticket IDs to text:

```python
import time
import anthropic
from anthropic.types.message_create_params import (
    MessageCreateParamsNonStreaming,
)
from anthropic.types.messages.batch_create_params import Request

client = anthropic.Anthropic()

requests = [
    Request(
        custom_id=ticket_id,
        params=MessageCreateParamsNonStreaming(
            model="claude-opus-5-5",
            max_tokens=4096,
            messages=[{
                "role": "user",
                "content": f"Summarize this support ticket in one sentence:\n\n{text}",
            }],
        ),
    )
    for ticket_id, text in tickets.items()
]
batch = client.messages.batches.create(requests=requests)

while True:
    batch = client.messages.batches.retrieve(batch.id)
    if batch.processing_status == "ended":
        break
    time.sleep(60)

results = {}
for result in client.messages.batches.results(batch.id):
    results[result.custom_id] = result.result
```

The loop asks for the status once a minute until it reads `ended`. Since results arrive in no fixed order, each is filed under its `custom_id`. The dictionary ends up with 400 entries, because failed requests get a result too.

Suppose that 395 results have the type `succeeded`, meaning that Claude replied, and five have the type `errored`. The app pays nothing for those five. It also wouldn't pay for `expired` requests, where 24 hours passed before Claude got the request, or `canceled` ones, where the batch was canceled before Claude got the request.

The error type decides the next move. If the five show `overloaded_error` or `api_error`, the trouble was on Anthropic's side, and they go unchanged into a new batch. An `invalid_request_error` requires fixing the request first. Any other type, `billing_error` or `not_found_error` for example, calls for looking up the error and checking the request and account settings before resending. The 395 replies are used once their `stop_reason` is confirmed not to be `"refusal"`.